**I changed `scheduler.max_concurrent_turns` on a self-hosted Claude Managed Agents test server that uses `store.backend: memory`, and it doesn't seem to matter. Wrong setting?**

Yes, for that backend. `scheduler.max_concurrent_turns` (default `128`) is for `store.backend: postgres` only. The same goes for `scheduler.claim_poll_interval`, which sets how often a server with a free turn slot checks the database for waiting work. Its default is `1s` and its minimum is `50ms`.

With the memory store, use `limits.max_active_sessions` (`CMA_LIMITS__MAX_ACTIVE_SESSIONS`). It's the most sessions that run a turn at once, it defaults to `64`, and `0` means no limit. That setting is for `store.backend: memory` only, so if production runs on Postgres, size it with the `scheduler` settings rather than copying the test value over.